Nadia built a small Python pipeline for a marketing agency that saves each agent-written campaign proposal to disk. It reads only the streamed text, and every so often the saved file is nearly empty even though the agent clearly did the thinking.

Her agent runs in plan mode of the Claude Agent SDK (`permission_mode="plan"`), which produces an execution plan instead of carrying out the task. A plan can come out in three ways: as direct text, through the Write tool, or in Claude's internal plan directory. Capture code therefore needs to extract from multiple sources. The Claude Cookbook's chief of staff agent has a helper for each: one searches text blocks from the message stream, one checks content captured from Write tool calls, and one looks for a recent `.md` file in `~/.claude/plans`. Nadia should cover all three.